An organization can put one of its shared Claude artifacts in front of members by pinning it, so that they see it before the others. Who is able to open the artifact stays the same after a pin. Both the pinning and the later removal of the pin appear in the Compliance API activity feed (`GET /v1/compliance/activities`), where `action` reads `"pinned"`, `"unpinned"` or `"unspecified"`. The activity's type is `claude_artifact_organization_pin_updated`, and the object is `ClaudeArtifactOrganizationPinUpdated`.

```
GET /v1/compliance/activities?activity_types[]=claude_artifact_organization_pin_updated
```